The token exchange in a GitHub Actions job running the Claude CLI's `ant apply` can work without a workspace ID, provided its Workload Identity Federation rule is enabled for a single workspace: the one `claude-lock.json` records. The rule also has to recognize the job. Declaring `environment: agents-prod` (guarded in GitHub by required reviewers, main only) makes the identity token's `sub` claim `repo:<owner>/<repo>:environment:agents-prod`, and the rule field that must match this value is `subject_prefix`.